**Q: My Claude Managed Agents session is twenty minutes in and heading the wrong way. Am I stuck waiting for it to finish?**

You can step in while it runs. Claude Managed Agents (beta) offers two ways to do this during a session, which is a running agent instance working on a task. The first is steering: send additional user events, meaning more user messages from your application, to guide the agent as it works. The second is interrupting the agent so that it can change direction.

If you forgot to mention which folder matters, a follow-up user event can supply that guidance. If the whole approach is off, interrupt the agent and redirect it.